**A forked session waits on disk until resumed**

Creating a branch of a conversation in the Claude Agent SDK for Python, version 0.1.51 or later, starts no agent run. The result is only a new transcript file, which becomes a live conversation again when `query()` resumes it. The ID to resume is `fork.session_id`, returned by `fork_session()`.

```python
from claude_agent_sdk import ClaudeAgentOptions, ResultMessage, fork_session, query

DEMO_DIR = "/path/to/project"
fork = fork_session(source_id, directory=DEMO_DIR, title="Worktree CLI names (round 2)")

opts = ClaudeAgentOptions(cwd=DEMO_DIR, resume=fork.session_id)
async for msg in query(prompt="Give me three more names, but punnier.", options=opts):
    if isinstance(msg, ResultMessage):
        print(msg.result)
```